Traces for a farm-equipment dealer's support system have three blind spots: an older bot that uses OpenAI-style requests, the parts lookups Claude makes on the dealer's tool server, and the calls the advisor tool makes to its own model. An engineer has been filling the gaps with manual timers.

API tracing, which exports OpenTelemetry spans (records of single operations) for Claude API requests, began covering all three in December 2026:

| Date | Traffic | Span |
|---|---|---|
| December 15, 2026 | OpenAI-compatible endpoint, `POST /v1/chat/completions` | `anthropic.chat.completions.create` |
| December 15, 2026 | Requests and notifications sent to MCP (Model Context Protocol) servers | MCP client span |
| December 16, 2026 | Each call the advisor tool makes to its model | `anthropic.model_request` |

The advisor's spans carried the advisor's model and token usage, so the engineer can chart that usage from the traces.